**Reference: reading the signals from a hill-climbing eval run**

During `/claude-api hillclimb`, an agent re-runs a fixed eval after each change to a Claude-powered app. The eval scaffold's runner reports its state in several ways, and they deserve different levels of trust. Below, `vN` is the round's directory, N is the number of cases and R the repetitions (reps) per case.

| Signal | What it tells you | What to do |
|---|---|---|
| `vN/progress.txt` | A mirror of the `k/N done ... ~Ns left` line, which the scaffold prints every 30 seconds. | Use it to answer status questions in a single line. |
| Completion notification | The background process has exited. | Inspect the files on disk before believing that the run is complete. |
| `vN/results.jsonl` with N×R rows, and `vN/summary.json` present | The round finished. | Regenerate `report.html` and report the score. |
| `vN/results.jsonl` with fewer than N×R rows | The run ended early. | Re-launch the same command. |
| Exit code 2 | The harness hash differs from the one last recorded with `--approve-harness`. | Show the user the diff and wait for their OK. |

The last two rows call for different responses. Missing rows are repaired by repetition: resume is idempotent for each (case, rep) pair, so a run of 25 cases and 4 reps that stopped at 62 rows picks up where it left off and works toward 100.

Repetition does not clear exit code 2. That code comes from the harness-integrity gate, which hashes the runner, nearby lockfiles and the files in `_state.json.harness_paths`. Whether a listed file was edited by mistake or on a proposal from the analyzer subagent, the next run stays stopped until the user has reviewed the change.